At least $10,000 in credits was put on offer for eligible Claude Enterprise organizations, with two time limits attached: the claim has to be made by January 15, 2027, and the credits expire 30 days after the organization claims them. Terms apply to the offer. Anthropic announced these Code Review credits when Code Review left research preview. The product became available to both Team and Enterprise organizations, while the credit offer names only eligible Enterprise ones.